A data analyst is splitting chat renames into two columns, "done by Claude" and "done by a person". Her script puts anything without a marker into the second column.

That rule overreads the data. In the Claude Compliance API activity feed (GET `/v1/compliance/activities`), a `claude_chat_updated` activity has an optional `acted_through` field for the software known to have made the update on the actor's behalf. Its values are `claude_tool`, `unspecified` or null. `claude_tool` marks a rename made through Claude's built-in tool for renaming chats, and the field is omitted otherwise. Its absence does not show that a person made the update.

An accurate name for her second column is "not marked as `claude_tool`". The script should also accept values it has never seen instead of failing on them, because more `acted_through` values may be added over time.